A file path argument that lost its last characters is still a string, so it can still fit a tool's schema. Under strict tool use on the Claude API (`strict: true`), a truncated call like that can remain in the response when generation hits the context window limit, meets a stop sequence, or ends in a refusal. To avoid acting on the partial value, run tools only for responses with `stop_reason: "tool_use"`.